A robotics company builds everything on shared servers that carry its toolchain, yet new hires keep starting coding sessions on their laptops, where the builds fail. The IT administrator wants Claude Desktop to offer only the servers.

For third-party (3P) deployments, Claude Desktop v4.23118.0 (2026-11-05) added `disableDesktopLocalSessions`. It turns off Code sessions that run on the device, so Code offers only remote environments such as SSH. Sessions in WSL on a Windows laptop count as running on the device, and they are turned off too. When the administrator sets `disableDesktopLocalSessions`, she should set `sshHostAllowlist` too, the list of SSH hosts that connections are checked against, and put the build servers on it.